**Two kinds of tools in the Claude API: who runs the code**

Tools in the Claude API differ in where their work happens. A user-defined tool is one that the developer describes with a name, a description and a JSON Schema, and whose logic lives in the developer's application. A server-side tool is operated by Anthropic on its own infrastructure.

For a user-defined tool, Claude can only ask. Its request appears in the response as a `tool_use` block, and three duties then fall to the application: run the tool with the input Claude supplied, return the outcome in a `tool_result` message, and carry the conversation forward.

The code execution tool shows the other arrangement. It lets Claude run code inside a secure, sandboxed container, and the client executes nothing. The developer adds the tool definition to the request, and Claude handles the rest. That definition carries no schema at all, only a type and a name placed in the `tools` array:

```json
{
  "type": "code_execution_20260120",
  "name": "code_execution"
}
```

This single entry gives Claude two capabilities automatically. `bash_code_execution` runs shell commands, and `text_editor_code_execution` creates, views and edits files. Neither needs an entry of its own.

A weather lookup against your own service is therefore a user-defined tool with a loop around it, while a calculation that Claude writes and runs in the sandbox needs only the declaration above.